**When a client library may check a request itself**

The size of a local file is something the API never sees, and that kind of value is what client-side checks are for. Unsupported media types, lengths and formats are another matter: the API rejects them and the caller gets an actionable error. The library otherwise transmits the request as built, with nothing hoisted, merged, reordered, defaulted or dropped, and any safety cap of its own can be configured. Anthropic's anthropic-sdk-rust CLAUDE.md gives contributors these rules on requests.